In "Using LLMs to secure source code," a May 27, 2026 guide to working with Claude Opus, Anthropic reported that frontier models benefit from increasingly simple prompts during vulnerability discovery. More prescriptive prompts make discovery worse, a result Anthropic called counterintuitive: long checklists tend to reduce the model's creativity and generate fewer novel bugs. The guide recommends instead giving the discovery agent context that it can load as needed, such as the threat model, architecture docs, and results of past scans.